**Q: A contract is a contract, surely? I'd expect Anthropic's review-contract skill to give the same analysis whether I'm the buyer or the seller.**

The skill takes the opposite view. According to review-contract, part of the Legal Productivity Plugin in anthropics/knowledge-work-plugins, the side you are on (vendor, customer, licensor, licensee or partner) "fundamentally changes the analysis." Its example is that limitation of liability protections favor different parties.

The type of contract matters too. The skill says that whether the document is a SaaS agreement, a professional services contract, a license, a partnership, a procurement contract or something else affects which clauses are most material. Identifying the contract type and determining the user's side are the first two steps of its clause-by-clause analysis.